**Migration memo: replacing a pattern-matching filter with Claude**

Our forum screens user posts with simple pattern matching backed by a bag-of-words model, a traditional machine learning (ML) technique. This memo lists the filter's weaknesses and how Claude addresses each.

**Tone, intent and context.** Approaches like ours often have difficulty capturing these. Two test comments show what is required. "The main actor really killed it!" uses a metaphor and should be allowed. "Delete this post now or you better hide. I am coming after you and your family." contains no explicit mention of violence and should still be flagged. Human reviewers grasp such meaning well but need time to read each post. Claude pairs semantic understanding with quick decisions.

**Rule changes.** Altering an established ML system is laborious and data-intensive. Claude can adapt to new or revised moderation policies without extensive relabeling of training data.

**New languages.** On the ML route, each supported language typically means another model or an extensive translation process. On the human route, it means hiring people fluent in that language. Claude can classify content in various languages with no separate models and no extensive translation process.

**Cost and schedule.** Rebuilding the ML system would take significant engineering resources, ML expertise and infrastructure spending, and moving to human moderation would cost more than that. With Claude, a sophisticated moderation system can be operational in significantly less time and at much lower cost.

**Proposal.** Evaluate Claude on a set of forum posts that includes both test comments above.